K builds per variant is one of two fixes for an eval hill-climb on a Claude-powered app in which the tuned prompt generates the scored artifact and build-to-build spread exceeds a plausible one-edit effect. Each variant is built K times, and variants are compared by their means pooled across builds. The other fix moves the lever closer to the score. More reps (repeated eval runs) over a single build is not a fix, since those runs cannot see variance between builds.